**Q: We're comparing the Messages API with Claude Managed Agents for a research assistant. Do both give us the same say over Claude's reasoning?**

They don't. The feature is called thinking, and your control over it depends on the product.

With the Messages API, thinking is on by default and requests have a `thinking` field. Sending `thinking: {"type": "disabled"}` turns it off on models that accept that value, and setting `thinking` turns it on where it's off by default.

Managed Agents keeps thinking on at all times and sets the thinking configuration itself, so the agent definition contains no `thinking` field. What you can tune there is effort, set on the agent's model. If your assistant needs a direct on/off setting, that exists in the Messages API, and the "off" value works only on models that accept it.